**Why Claude may pass over a skill in a Claude Agent SDK session**

Claude chooses on its own, based on context, when to use an Agent Skill in a Claude Agent SDK session. A skill can therefore go unused even though its `SKILL.md` file was discovered and the `skills` option allows it. In that case, look at the text that tells Claude what the skill is for, and make sure the wording is specific and contains keywords relevant to the requests it should handle. That text is the skill's description, set in the `description` field of the frontmatter.